**Holding keys while dragging**

To keep "shift", "ctrl" or "ctrl+shift" pressed while the cursor is dragged, a `left_click_drag` call in the Claude Messages API's `computer` toolset names the key combination in its input, next to the start and end coordinates. Supplying one is not required, since the value can be omitted or set to null. The string goes in the `text` field of `ComputerLeftClickDragInput`.

```
ComputerLeftClickDragInput
  text: optional string or null
```